Hook events in Claude Code, the lifecycle points at which user-defined hooks run, fall into three cadences:

- Per session: `SessionStart` and `SessionEnd`.
- Per turn: `UserPromptSubmit`, `Stop`, `StopFailure` and `Interrupt`.
- On every tool call inside the agentic loop: `PreToolUse` and `PostToolUse`.

The last cadence has one exception. Calls to `EndConversation` skip both `PreToolUse` and `PostToolUse`, so hooks on those two events do not run for them.